Two things should happen, in order, once a backend has requested a graceful close of a Zoom RTMS stream by sending `STREAM_CLOSE_REQ` over the signaling WebSocket. A response to the request comes first, and the ordinary shutdown and cleanup of the connection come after. The Zoom plugin in Anthropic's knowledge-work-plugins repository documents this sequence in its RTMS connection reference, which names the response message `STREAM_CLOSE_RESP`.